**Q: If our machines have plenty of open capacity, the quote-build skill will just confirm the customer's date, correct?**

No. Free machine hours are only part of the delivery-date check in the Claude for Manufacturing plugin's quote-build skill. After looking at the hours a job adds and the load already committed, the check turns to material lead time, which the skill says frequently dominates the date. Its example is steel: "A four-week steel lead time makes a three-week delivery impossible regardless of what the machines are doing." An idle shop still cannot ship in three weeks if the steel takes four weeks to arrive. In that case the skill has Claude report that the requested date cannot be met and give the earliest one that can.